**Will the agent forget my system note after one reply?**

*I picture a `system.message` in Claude Managed Agents as a one-off hint: the agent reads it, answers, and it's gone. Right?*

It persists. In Claude Managed Agents, which is in beta, the content of a `system.message` event is privileged, system-level context. It begins to apply on the turn it accompanies, and it keeps applying to all subsequent turns in that session.

Say you send "Keep answers under three paragraphs" as a system message on the fourth turn. That guidance covers turn four, then turn five, turn six and the rest, without being sent again. Write the text with that lifespan in mind. The event is available only when the agent's primary model supports `system.message`.